**Q: Can Claude touch another company's S3 bucket through the IAM role we connected to Claude Tag? I'd like it to stay in our AWS organization.**

It can, when two policies agree. With an AWS role connection in Claude Tag's federated agent access, Claude can reach a resource in another AWS account if the role's permissions policy and that resource's policy both allow it. A shared host such as `s3.us-east-1.amazonaws.com` doesn't prevent this, since it serves every AWS customer. To keep the role inside your organization, name your own resources in the policy, or add an `aws:ResourceOrgID` condition. For S3, you can also allow only your bucket's own host on the connection, such as `example-reports.s3.us-west-2.amazonaws.com`.